**Telling the MCP tunnel proxy which suffix to cut off**

Route entries in an MCP tunnel proxy are keyed by bare subdomains like `echo`, while incoming hostnames carry the whole domain, as in `echo.abcd1234.tunnel.anthropic.com`. To match the two, the proxy has to know which trailing part to strip before it consults `routes`. For MCP tunnels on Claude Platform (research preview), you supply that suffix in `config/mcp-proxy.yaml` through `tunnel_domain`, a field that must always be set.